At a marketing-copy platform, an admin is about to accept Anthropic's agreement for offering zero data retention (ZDR). The developer assumes it will affect only the workspace she named for qualifying clients, while everyone else's requests still run through the Default Workspace.

The reach is wider. For an organization with Legacy ZDR, accepting the Platform Zero Data Retention terms in the Verification Portal gives its workspaces access with ZDR to the models that the terms cover. Once access is on, it applies to every workspace without 30-day retention in the organization that serves end customers (the platform's clients). The Default Workspace is included.

On these models, clients who aren't eligible must get standard data retention. She therefore sets up a separate workspace with 30-day retention for them before sending any of their requests to the covered models.